Notion's Claude agents take user feedback into their skills, according to product manager Eric Liu. Every time a person says "this is a great prototype" or "this is a great PDF," that feeds into the skills. Liu told Anthropic that the quality keeps improving without someone manually updating the knowledge base. The agents run on Claude Managed Agents through Notion's External Agents feature.